**Why claude.ai refuses a marketplace repository**

A member tries to add a plugin marketplace from a git repository, on claude.ai or on the Desktop app's **Customize** or **Plugins** page outside the Code tab, and is turned away. This refusal applies to personal and organization-wide additions alike, and it means the repository is named on the blocklist or isn't allowed by the allowlist. claude.ai doesn't revisit marketplaces that predate the lists, and it skips uploaded plugins. The behavior comes from setting `strictKnownMarketplaces` and `blockedMarketplaces` in the claude.ai admin console, which Claude Code sessions reading server-managed settings also enforce.